A hobbyist who runs weekly trivia nights wants his Windows bot to print each answer that players type during the video call, along with who typed it. He also wants to see when something goes wrong.

Two callbacks cover this in the Zoom plugin's Windows example for the Zoom Video SDK, in Anthropic's knowledge-work-plugins repository. Both are methods of the delegate, the class that receives SDK events.

```cpp
void onChatNewMessageNotify(IZoomVideoSDKChatHelper* helper,
                            IZoomVideoSDKChatMessage* msg) override {
    std::wcout << L"[CHAT] " << msg->getSendUser()->getUserName() 
               << L": " << msg->getContent() << std::endl;
}

void onError(ZoomVideoSDKErrors errorCode, int detailErrorCode) override {
    std::cout << "[ERROR] Code: " << errorCode 
              << ", Detail: " << detailErrorCode << std::endl;
}
```

Incoming chat arrives through `onChatNewMessageNotify`. The sender's name comes from `msg->getSendUser()->getUserName()` and the text from `msg->getContent()`. Errors arrive through `onError`, which carries a `ZoomVideoSDKErrors` code and an integer detail code, and the example prints both.